A missing value in a clinical note can be reported honestly as a null with a stated reason instead of being filled with a guess. Anthropic's experimental Claude for Healthcare plugin follows this approach in its skill clinical-note-extract. For values that are found, the skill attaches the span, meaning the passage quoted word for word from the note. Its output is organized as a single record for each note supplied, with fields set by the schema of variables given alongside the notes.